Before adding a regulatory feed, it helps to know how hard it is to read, what access it demands and whether it still works. Structured JSON APIs rank first and semi-structured RSS/Atom next, while HTML pages call for scraping or change detection and email-only channels depend on a Gmail/Outlook MCP. Access is None (open), Key (free, registered API key) or Paid (subscription). Feeds that users or regulators have reported as discontinued or unreliable carry ⚠️ and need checking before setup. These conventions belong to the reg-feed-watcher skill's Regulatory Source Catalog in the regulatory-legal plugin of Anthropic's claude-for-legal repository.